Running a multi-step task on someone's behalf can involve opening files on their computer, writing files there, and using the work apps they have connected. The version of Claude that does these things is called Claude Cowork. Anthropic's product guide for it lists exactly these abilities: reading and writing files on the user's computer, using connected work apps, and running multi-step tasks for the user.